# Vercel on the Claude Marketplace: An Overview

Vercel appears on the Claude Marketplace under the heading "Agentic Infrastructure | Powered by Claude." Its one-line summary there reads: "Deploy AI agents, apps, and websites in seconds with security and governance." The product therefore covers three kinds of output, namely agents, applications, and websites.

## Division of work

The listing describes a split between two roles. The user builds with Claude, and Vercel takes on the rest, which the listing names as four jobs: deployment, security, governance, and global delivery. Vercel says the product is "built for everyone, from a person with an idea to a professional developer," so the stated audience includes people at both ends of that range.

## What happens at deployment

Two of those four jobs are tied to named products that apply once an app is deployed. For delivery, the listing says that Vercel CDN, the company's content delivery network, puts every deployed app milliseconds away from the user. For security, it says that every deployed app is secured with Vercel Firewall automatically. Both statements are claims made in Vercel's listing.

## Purchasing

Vercel is available to buy through the Claude Marketplace, where its page carries a "Request to buy" option. An organization that already has an Anthropic commitment can apply that commitment to the purchase. The page invites buyers to contact the team to find the right path for their organization.